**Is Auto, Claude's model router, something every Enterprise customer has now?**

No. Anthropic announced Auto on December 14, 2026 as a beta, and it is limited to eligible Claude Enterprise organizations. Anthropic states that not every organization is eligible and points to its Help Center for more information. Auto is a model router, meaning a feature that selects which Claude model and effort level handle each new chat in the unified Claude experience. In an eligible organization, the people who can turn the beta on are the admins.